A furniture maker treats its design agent's notes on joinery as an archive. The agent may add and revise entries, but the owner wants nothing to disappear just because the agent removed a file.

For memory stores in self-hosted sandboxes on Claude Managed Agents (beta), the `EnvironmentWorker` option `memory_sync_deletions` (TypeScript `memorySyncDeletions`, Go `MemorySyncDeletions`) decides whether a local deletion also deletes from the store. Uploads and downloads are unaffected.

- `"enabled"`, the default, deletes the memory after a later sync confirms that the file is still gone.
- `"log_only"` performs identical checks and merely logs what it would have deleted, which helps before trusting `"enabled"`.
- `"disabled"` never deletes from the store.

The archive calls for `"disabled"`. In Go, the values are `environments.MemorySyncDeletionsEnabled`, `environments.MemorySyncDeletionsLogOnly`, and `environments.MemorySyncDeletionsDisabled`. The `ant` CLI worker always keeps the default.